Two developers at a consultancy are deciding which ready-made instructions to ship. Amara owns a document management server and Felix owns a data analysis server, both built on the Model Context Protocol (MCP). Felix suggests a shared list of all-purpose templates for both.

MCP prompts, the pre-built instruction templates that a server offers its clients, work best when they are specialized for that server's domain. Amara's document server might offer prompts for formatting, summarizing or analyzing documents. Felix's data server might offer prompts for generating reports or visualizations. Each of them should start from the jobs users bring to that particular server and write prompts for those. The goal is prompts crafted and tested well enough that users prefer them to writing their own instructions from scratch.